The renewal-tracker skill is fed two values from each SaaS agreement under review: the exact date on which it renews and the notice window for cancelling. Claude therefore extracts and records both every time, including when the auto-renewal terms match the team's positions and nothing is flagged. This requirement is written into saas-msa-review, the subscription agreement review skill in the commercial-legal plugin of Anthropic's claude-for-legal repository.